`anthropic.apiKey`, `anthropic.authToken` and `anthropic.baseUrl` are Java system properties that the Anthropic Java SDK recognizes. They supply the Claude API key, the auth token and the base URL when the client is configured by `fromEnv()`:

```java
AnthropicClient client = AnthropicOkHttpClient.fromEnv();
```

They are an alternative to the environment variables `ANTHROPIC_API_KEY`, `ANTHROPIC_AUTH_TOKEN` and `ANTHROPIC_BASE_URL`. One caution applies to credentials: a value passed with the `-D` flag appears on the command line, which other users of the computer might be able to read, so the environment variable is the recommended place for it.